**Question:** Old habit from 2024: you always size the prompt before asking Claude for a very long response. Still necessary?

**Answer:** A change on September 29, 2025 removed that step for developers who want as much output as possible. On that date Anthropic introduced a new stop reason, `model_context_window_exceeded`. A stop reason is the value that tells you why a response ended. With this one in place, you could request the maximum possible tokens without first calculating the size of your input. If your code branches on a fixed list of stop reasons written before that date, add a case for `model_context_window_exceeded` so that it's handled deliberately.